An engineer sizing a Windows machine for a lecture-archiving tool asks how much data uncompressed meeting video will push through memory. The Zoom plugin's raw video capture guide for the Windows Meeting SDK puts numbers on it. A raw frame in YUV420, a format with full-resolution brightness and quarter-resolution color planes, takes 1.38 MB at 720p (1280x720) and 3.11 MB at 1080p (1920x1080). Those sizes follow from the format's total of `width * height * 1.5` bytes. At 30 fps, 720p comes to about 41 MB/sec and 1080p to about 93 MB/sec, so the larger resolution more than doubles the flow. To get high performance at those rates, the guide recommends buffering frames and handling them on separate processing threads.